`networking`, an attribute of `auth.environment_variable` on the `anthropic_beta_vault_credential` resource of the Anthropic Terraform provider, sets the outbound hosts on which the credential's secret value is substituted. It is configured through either of two optional nested attributes, `limited` and `unrestricted`. The `limited` option takes an `allowed_hosts` list of destination hosts, as shown here:

```terraform
networking = {
  limited = {
    allowed_hosts = ["api.example.com"]
  }
}
```